**Defensive coding: the rule as Anthropic wrote it**

"Defensive coding" labels one rule in the sample prompt Anthropic provides for when Claude Opus 4.5 or Claude Opus 4.6 overengineers. It rules out protective code for impossible scenarios and confines validation to system boundaries, the places where user input or external API data enters. The rule reads:

```text
- Defensive coding: Don't add error handling, fallbacks, or validation for scenarios
that can't happen. Trust internal code and framework guarantees. Only validate at system
boundaries (user input, external APIs).
```